**Question.** I was told a failed security scan on a custom Skill in claude.ai is final, and that we'd have to scrap the Skill. Is there really no override?

**Answer.** An override exists for some failures. In a Claude Enterprise organization with Skill content scanning on, a custom Agent Skill that fails its scan in claude.ai or Claude Cowork is blocked from use, but two kinds of people can allow some of those Skills: organization owners, and members whose custom role can manage **Libraries**.

This applies to some failed Skills, so don't promise your team that any failure can be reversed. The scan checks for signs of malicious behavior, including hidden code execution and data sent to an outside service, and it complements the manual review checklist, which you complete before deploying any Skill.